**Theme Examples: an animated backdrop plugin for the Claude desktop app**

Theme Examples is a plugin in the Claude marketplace that changes what appears behind the chat in the Claude desktop app. It supplies thirty-eight animated backdrops, and it pairs them with frosted-glass panels. The marketplace presents it as an example plugin, one meant to be read, copied and changed, so it serves both as a working set of themes and as a starting point for someone who wants to adapt it.

A backdrop in this plugin, also called a theme, applies at one of two scopes. It can be set one per project, or it can be set one per session. To see what the thirty-eight backdrops are called, a user runs a slash command, which is a command that begins with a forward slash:

```
/custom-theme list
```

Beyond the backdrops, the plugin has a fireworks effect that plays over the current theme, and the effect has two triggers. The first depends on the conversation: when Claude says "merged", the fireworks go off. The second is manual and uses a slash command of its own:

```
/fireworks
```

The two commands therefore do different jobs. `/custom-theme list` is informational and names the backdrops, while `/fireworks` produces a visible effect, the same display that the word "merged" from Claude sets off.